The `read_only_repositories` field holds a Claude Tag Bundle's read-only repository list, and `repositories` holds its write access list. Spelling varies by SDK language. Java and PHP use `readOnlyRepositories`, while C# and Go use `ReadOnlyRepositories` and `Repositories`. Both fields belong to the Claude Tag API, which is in beta and available to Claude Enterprise organizations only.

```json
{
  "repositories": ["acme/api"],
  "read_only_repositories": ["acme/docs"]
}
```